The `supplier-quote-request` skill in Anthropic's Claude for Manufacturing plugin sets two rules on the volumes shown to suppliers in a request for quote. The first reads, "Never inflate a forecast to get a better price." The second covers parts with no usage history: Claude is told to say so in the request rather than omit the volume.